A chief executive reads a first-pass memo whose flags mostly favor her company and wants a demand letter sent that afternoon, without waiting for counsel. Her operations director is uneasy and looks for grounds to slow down.

The memo came from the infringement-triage skill in the ip-legal plugin of Anthropic's claude-for-legal repository, and the skill carries a direct warning. Acting on a triage without attorney review, it says, is how companies end up on the wrong side of fee awards, Rule 11 sanctions, declaratory-judgment actions and, for patents, treble damages.

The warning covers four kinds of action: sending a cease-and-desist, refusing to stop, filing suit, or deciding not to. Choosing to do nothing counts as acting on the triage too. The director's step is to put the memo before an attorney before the company moves in any direction.